**Troubleshooting a measured latency search on the Claude API**

A measured latency search compares configurations (model, effort and thinking) on an eval against the baseline, the current setup.

**The budget ran out during combinations of changes, before the leading configurations had full passes.** The spending order was inverted. It runs: single-request, log and count routes with caching first; the quick first pass over model configurations; a first full pass for survivors; later passes; single changes on the eval by expected saving; combinations last.

**The price range looks unreliable.** Ahead of any run it comes from token counts in logs or code plus current pricing, so it is an estimate and should be called one. After the baseline run, replace the baseline's figure with its measured cost per request.

**Runs are expensive and input tokens dominate.** Deal with caching first, since it cheapens everything after. Then reduce the task slice. Removing the side-by-side baseline is not an available saving.

**Caching was kept, but nobody checked quality.** Repeated cold-versus-cached timing of one representative request shape settles caching and adds it to the baseline. If the search enabled it, the first pass needs one baseline with caching off so that the eval sees it.

**A promising configuration vanished after the quick pass.** Only clear losers should go: those under the quality bar by more than the preset margin, or slower than another beyond the noise while neither better nor cheaper. One that exceeds the cost limit beyond the noise is labeled as such and skips the full pass.